Two files in a Ruby app for a public library's book recommendations configure Claude's reasoning output, and they spell the same option differently. One has a trailing underscore. A new contributor takes it for a typo and opens a pull request to remove it.

Both spellings are right, each in its own context. The option is `display`, part of the `thinking` parameter in the Claude Messages API, and it sets which text thinking blocks hold. In Ruby, a plain hash takes the key `display:`, as in this setting for Claude Opus 4.7:

```ruby
thinking: {type: "adaptive", display: "summarized"}
```

The typed Ruby class names the field `display_`, with the underscore. The file that builds the typed class should keep `display_`, and the file that passes a hash should keep `display:`.